Two requests take the place of one when a job's result and a user's message are ready at the same moment on a particular model. The first request carries only the result of the call that had been marked `status: "running"`. The user's text follows once Claude has responded. This ordering in async tools on the Claude Messages API is for Claude Haiku 5.5, because a late result that shares a message with the user's text is disregarded more often by that model.